The Claude Enterprise IP allowlist (beta) is a Claude Enterprise organization's own list of IP ranges from which covered apps may be accessed. Owners and primary owners can set it up. It applies to the entire organization, and owners are included in it. If a user's sign-in is stolen, the list makes it much harder for an attacker to use that sign-in.